**Aggressive, Measured and Conservative: the three enforcement postures in the ip-legal plugin**

Part 4 of the cold-start interview in the ip-legal plugin (anthropics/claude-for-legal) is called "Enforcement posture" and is allotted 2-3 minutes. It asks where the user's practice lands on an apparent infringement, such as a knockoff mark, a copied image or a product that looks too close. The three options differ in how readily the practice asserts its rights.

- **Aggressive** practices send cease-and-desist letters (C&Ds) early and are willing to file.
- **Measured** practices open with a soft letter or outreach. They escalate only if ignored or if the commercial impact is real.
- **Conservative** practices assert only when filing is probable and the business has signed off on the fight.

The choice feeds /infringe and /cd. According to the cold-start-interview skill, "every triage and draft gets run through your posture before the skill concludes."

Three follow-up questions add detail to the label. The first asks for the pattern that triggers a C&D and insists on the user's own words; its prompts include likely confusion plus commercial harm, any use of a registered mark, or only when a takedown won't work. The second asks when a soft letter goes first and who receives it, offering individuals, small commercial users and sympathetic counterparties as prompts. The third asks when the user just files, suggesting repeat infringers, counterparties with a known willingness to fight and situations where the clock is running.

Part 4 ends with the user confirming an approver for each letter type. The skill calls this the single most important setting in the plugin because "sending a C&D starts a fight," and says a letter drafted by the cease-and-desist skill is run through the named approver and waits for sign-off before it goes anywhere.